Automatic plugin updates in local Code sessions of Claude Desktop on third-party (3P) work only if the perimeter firewall allows two groups of hosts: the host of each plugin marketplace that has auto-update on, and the hosts that its plugins come from, such as `github.com`. An SSH host also needs to reach these hosts for the plugins installed on it, in Claude Desktop 20.3155.0 or later, or in 19.39161.0 or later with the Enterprise Admin Console. The in-app **Egress** allowlist can leave these hosts out.